**`IClosedCaptionController::StartLiveTranscription()`**

`StartLiveTranscription()` starts the live transcription service, meaning automatic speech-to-text, in the Zoom Meeting SDK for Windows. It is a method of `IClosedCaptionController`, takes no arguments and returns an `SDKError`. The Zoom plugin's captions example in anthropics/knowledge-work-plugins treats any value other than `SDKERR_SUCCESS` as a failure, and a comment in that failure branch notes that host permission may be needed.

```cpp
// Start live transcription service
err = g_captionController->StartLiveTranscription();
if (err != SDKERR_SUCCESS) {
    std::cerr << "Failed to start transcription: " << err << std::endl;
    // May need host permission
}
```